`CLAUDE_ASYNC_AGENT_STALL_TIMEOUT_MS` sets a timer that Claude Code uses to detect stalled subagents, and every stream event resets that timer. When a stall is detected, Claude Code aborts the subagent and reports the stall to the parent. If the subagent was running in the background, Claude Code additionally marks its task as failed and attaches any partial result. Python Agent SDK applications pass this environment variable through `ClaudeAgentOptions.env`.